Mei-Ling, a game developer, runs Opus 5 as her main model in Claude Code. She asked at launch for Sonnet to double-check the work, the session opened normally, and an hour later no second opinion has appeared.

She had used the flag for the advisor tool, a deprecated feature that lets Claude consult a second model during a task:

```bash
claude --advisor sonnet
```

An advisor must rank at or above the main model, and an Opus 5 or later main model accepts only Fable or Opus 5 or later. When the model passed to `--advisor` can act as an advisor but ranks below the main model, Claude Code doesn't exit. The session starts, whether or not it is a background session, and the main model runs without the advisor. To get consultations, she needs to choose an accepted model, such as `claude-opus-5-5`.